**A three-hour, exercise-based AI course for scientists**

A scientist who has about 3 hours and wants to practice working with AI can do so in 40 short lessons, none shorter than 2 minutes or longer than 7. The majority ask the learner to try something directly in Claude. This program is Claude Academy's "AI Fluency for Scientists (beta)". Anyone looking for a credential should know that it awards no completion badge.